On a staging checklist for a car-sharing app's damage-report summarizer, the line "give Anthropic the address where our keys are published" has no answer. SPIRE Server and Agent are installed with defaults and issuing identities, but nothing is serving such an address.

That is expected. The SPIRE OIDC Discovery Provider, the helper that publishes `/.well-known/openid-configuration` and a JSON Web Key Set (JWKS) endpoint, doesn't come with a default SPIRE install. It has to be added as its own service next to SPIRE Server.

Workload Identity Federation (WIF) to the Claude API in `discovery` mode relies on that provider: it must be deployed, and its HTTPS endpoint must be publicly reachable, so an endpoint visible only inside the company network won't do. A team that won't expose one can export the JWKS and register it in `inline` mode instead.